**Assistant-message prefill**

Assistant-message prefill means ending the `messages` list of a Claude Messages API request with an assistant message, so that Claude continues from that partial text. Only the legacy model Claude Haiku 4.5 (`claude-haiku-4-5`) accepts it. Every current model refuses such a request with a 400 error: Claude Opus 5.5, Claude Sonnet 5.5, Claude Fable 5.1, and Claude Haiku 5.5. In Python, a prefilled messages list looks like this:

```python
messages=[
    {
        "role": "user",
        "content": "Give me a JSON dict with names of famous athletes & their sports.",
    },
    {"role": "assistant", "content": "Here is the JSON requested:\n{"},
]
```